# Search your codebase: patterns that break on Claude Sonnet 5.6

A text search through a Python project that calls the Messages API finds several migration problems before any request is sent.

**Search for `budget_tokens`.** A match such as Claude Sonnet 4.6's `thinking={"type": "enabled", "budget_tokens": 10000}` sets a thinking budget. Claude Sonnet 5.6 refuses it with this 400 error:

```text
"thinking.type.enabled" is not supported for this model. Use "thinking.type.adaptive" and "output_config.effort" to control thinking behavior.
```

Rewrite the call with adaptive thinking and an effort level:

```python
response = client.messages.create(
    model="claude-sonnet-5-6",
    max_tokens=16000,
    thinking={"type": "adaptive"},
    output_config={"effort": "medium"},  # or "max", "xhigh", "high", "low"
    messages=[{"role": "user", "content": "..."}],
)
```

**Search for `content[0].text`.** Any Claude Sonnet 5.6 response can open with `thinking` blocks, so the first block may not be text. Select blocks by `type`:

```python
for block in response.content:
    if block.type == "text":
        print(block.text)
```

**Search for filters in tool-use loops.** Code that strips or alters `thinking` blocks needs fixing. Each one goes back unchanged, even when it is empty.

**Search for `stop_reason`.** No matches means that nothing inspects why a response ended, and that check needs adding.

**Search for writes to stored history.** Claude Sonnet 5.6 expects append-only conversations, in which nothing before a returned thinking block changes. Finding edits is the first of four steps. The others are replacing each edit (instructions or tools can be changed without one), pinning an MCP server's tool list if it can change, and testing on Claude Sonnet 5.6 outside a batch. Projects whose history is managed by a product such as the Claude Agent SDK might have nothing to change.